**Q: I'm about to try growth-pulse for the first time. What does the report look like if I haven't picked a format?**

In Anthropic's Small Business plugin, the growth-pulse skill defaults to a visual artifact, an HTML page in the house style. Its five views (channel trend, funnel conversion, campaign return, product performance, customer sentiment) each get a panel. Revenue trend, cost per lead and win rate appear as stat tiles, with their comparison as the context line. Campaign return and product performance are tables with tabular-nums spend and revenue columns. Each view's status is a pill: good, warn, critical, or n/a in plain text. Three ranked actions close the page in their own panel. A "Best for skill" preference also gets the visual artifact, because five views compare best side by side on one screen.